A cloud architect at a media company supported two teams in October 2024. One reached Claude through Amazon's cloud and the other through Google's. Both wanted to hand over large groups of requests and collect results later, so she checked whether each platform allowed it.

The answer differed by platform when Anthropic launched the Message Batches API, its service for processing large volumes of queries asynchronously, on October 8, 2024. Customers using Claude in Amazon Bedrock could already use batch inference. Batch processing for Claude on Google Cloud's Vertex AI was described as coming soon. On launch day, then, her Amazon Bedrock team had a batch option, while her Vertex AI team had to wait for support that Anthropic had announced but not yet delivered.